# Questions administrators ask before moving Claude Desktop to Claude Enterprise

**If I leave my cloud provider keys deployed, do they still protect users?**

Mostly not. For a user working in Claude Enterprise, the majority of cloud provider settings have no effect, and that covers limits on permissions, plugins, and the browser.

**Will Claude Desktop tell anyone that a control stopped applying?**

No warning appears, even with the keys still deployed. Set up the replacements before you migrate.

**Which controls have no counterpart in Claude Enterprise?**

Three have none: telemetry opt-outs, the egress list for Code sessions, and managed MCP servers that run locally.

**Can I control how long tasks are retained?**

Only if your organization has the HIPAA configuration applied. The retention setting `cleanupPeriodDays` then covers tasks too, including migrated chats. Without that configuration, task retention has no replacement.

**How do I stop users from signing in somewhere their work won't migrate?**

Nothing migrates into another organization or a personal account. You can optionally give `forceLoginOrgUUID` the same organization ID as `importThirdPartyHistoryIntoOrgUUID`, and the app will block Claude accounts that don't belong to that organization. On Linux, where Claude Desktop is in beta, both keys go at the top level of `/etc/claude-desktop/managed-settings.json`:

```json
{
  "importThirdPartyHistoryIntoOrgUUID": "YOUR-ORGANIZATION-UUID",
  "forceLoginOrgUUID": "YOUR-ORGANIZATION-UUID"
}
```

**Does `forceLoginOrgUUID` affect Claude Console sign-in?**

It does when you keep the cloud provider keys and users click **Sign in with Claude Console**. In that case, `forceLoginOrgUUID` also needs the ID of every Claude Console organization that you allow.